`stop_details` and a refusal stop reason were added to Managed Agents session idle events in version 1.77.0 of the Anthropic Go SDK, released on 2026-09-30. The same version extended Managed Agents session errors with repository error types. Both additions concern Managed Agents sessions in the Go SDK.